**`input_transformations: []` on an unedited replay**

`input_transformations` is the Claude API response array where a dropped thinking block is reported when the `thinking-binding-controls-2026-08-01` beta is sent. On a model with preserved thinking, such as Claude Fable 5.2 or Claude Haiku 5.5, each thinking block is bound by its signature to the conversation before it. When that conversation is replayed without edits, the expected array is empty:

```text
input_transformations: []
```

The honest replay in the self-test of the Python probe `drop_block_probe.py`, which sends a freshly minted block back as turn two, expects exactly this value.